**Which Anthropic Terraform provider types work on both Claude Platform on AWS and Claude Models on Google Cloud (Anthropic managed)? I maintain one module for both.**

These resources, along with any data sources they have, are usable on both platforms:

* `anthropic_workspace`
* `anthropic_external_key`
* `anthropic_telemetry_destination`
* `anthropic_beta_agent`
* `anthropic_beta_environment`
* `anthropic_beta_vault`
* `anthropic_beta_vault_credential`
* `anthropic_skill`
* `anthropic_beta_memory_store`
* `anthropic_beta_memory`

Each of the two platforms also lets you use `anthropic_beta_skill`, `anthropic_beta_telemetry_destination`, `anthropic_beta_workspace`, `anthropic_compliance_settings`, and the `anthropic_models` data source. A shared module that uses only these types stays within what both platforms offer. Keep in mind that every type with `beta_` in its name calls a beta API.